**Comparison: Finished, Blocked and Declined Runs of Step 3**

Step 3 of the clinical-trial-protocol skill, which Anthropic publishes in its anthropics/healthcare repository, writes the intervention details of a trial protocol. The skill gives Claude different messages for a run that finishes, a run that is blocked and a run that the user declines.

| Outcome | Trigger | What Claude shows | What comes next |
|---|---|---|---|
| Finished | Intervention file written and metadata updated | A concise summary | Review the intervention details, then continue to the fourth step for assessments and statistics |
| Blocked by status | `step_2_status` shows that Step 2 is not completed | An error with the current status | Complete Step 2 first |
| Blocked by missing file | `waypoints/02_protocol_foundation.md` is not found | An error naming the expected path | Run Step 2 first |
| Declined | The user does not want the intervention details | A notice that they were skipped at the user's request | Step 3 is not completed, and the user can return later |

The finished run's summary lists the intervention name, the protocol version and date, the completion status, the sections completed and the size of the updated file. A DRAFT disclaimer is part of it.

Even a finished run leaves the protocol in draft form. The example notes for `waypoints/02_protocol_metadata.json` begin with "DRAFT for planning purposes" and record what is still required: biostatistician review, institutional review board (IRB) approval, FDA feedback, and completion of sponsor TBD (to-be-determined) items.